**Q: I want an agent to change an API and update the UI that calls it in one go, but those are two GitHub projects. Can Claude Managed Agents (Java SDK) see both at once?**

It can. One Managed Agents session accepts multiple GitHub repositories as session resources. Each repository is described separately, with its own URL, mount path and authorization token. For your case, `https://github.com/org/frontend` could be mounted at `/workspace/frontend` and `https://github.com/org/backend` at `/workspace/backend`.

In the Anthropic Java SDK's beta API, build one `BetaManagedAgentsGitHubRepositoryResourceParams` per repository. The backend one would be:

```java
BetaManagedAgentsGitHubRepositoryResourceParams.builder()
    .url("https://github.com/org/backend")
    .mountPath("/workspace/backend")
    .authorizationToken("ghp_your_github_token")
    .build()
```

The frontend one has the same shape with its own values.